The Agent SDK Development Plugin, Anthropic's agent-sdk-dev plugin for creating and verifying Claude Agent SDK applications, gives three steps in its README for a Python project that cannot import from `claude_agent_sdk`. Dependencies have to be installed, the virtual environment has to be activated if the project uses one, and the SDK's presence should be confirmed. The commands for the first and third steps are:

```bash
pip install -r requirements.txt
pip show claude-agent-sdk
```